Two supervisors in a customer support department disagree about their new AI agent. Ingrid wants it answering customers unsupervised from the first day. Paul wants every word it writes reviewed forever. The team is stuck between them.

Claude Academy's course "Building Effective Human-Agent Teams" backs a third path: build trust over time. A team grants an agent autonomy in proportion to the reliability it has demonstrated, and then expands that autonomy deliberately.

Under this approach, the track record decides how much freedom the agent gets. A new agent has demonstrated little, so its autonomy starts small, perhaps drafting replies that a person checks. Once it has proven dependable on a type of question, Ingrid and Paul can choose to widen what it handles alone. The widening is a decision they make on purpose, not something that drifts in unnoticed.